Ten platform terms are listed for Claude Code to use verbatim when it describes its work to a workshop participant: agents, environments, sessions, events, skills, custom tools, multiagent, threads, memory stores and session outputs. They are the exact names from Claude Managed Agents, and the instruction to stick to them appears in the CLAUDE.md of the "Ship Your First Managed Agent" workshop in the anthropics/cwc-workshops repository.